# Review guide: checking Unity code against the Zoom plugin's join pattern

The Zoom plugin for Claude, found at `partner-built/zoom-plugin` in the anthropics/knowledge-work-plugins repository, gives a Unity Session Join Pattern for the Zoom Video SDK. The questions below compare a Unity project's C# code with that pattern. These are the lines of the pattern that they concern:

```csharp
zoomSdk.Initialize(initParams);
zoomSdk.OnSessionJoin += HandleSessionJoin;

zoomSdk.JoinSession(sessionName, userName, token);

zoomSdk.GetAudioHelper().StartAudio();
zoomSdk.GetVideoHelper().StartVideo();
```

**Where is the join handler attached?** An event handler is a method subscribed to an event, and here `HandleSessionJoin` is subscribed to `OnSessionJoin`. The pattern places that subscription between two calls. `zoomSdk.Initialize(initParams)` comes before it, and `zoomSdk.JoinSession(sessionName, userName, token)` comes after it.

**How is media started?** The pattern goes through helper objects obtained from `zoomSdk`. Audio begins with `zoomSdk.GetAudioHelper().StartAudio()`, and video begins with `zoomSdk.GetVideoHelper().StartVideo()`. Both lines are written after the `JoinSession` call.

**Are handlers both bound and unbound?** The first of the pattern's two notes reads: "Bind/unbind Unity event handlers during scene lifecycle." The lines above show only the binding, so a reviewer should look elsewhere in the project for the matching unbinding.

**What happens when a scene is reloaded?** The second note reads: "Guard against stale handlers when reloading scenes." Code that follows the pattern should include such a guard wherever a scene that subscribes to Zoom Video SDK events can be reloaded.